Capping how much text comes back when Claude looks at a file is a setting on the tool declaration in the Claude API. The declaration itself needs just a type and a name, and a hand-written `input_schema` must be left out because the model already carries the schema, which cannot be modified. The Anthropic-defined tool in question is the text editor, enabled with `{"type": "text_editor_20250728", "name": "str_replace_based_edit_tool"}`, and the optional field that limits `view` output is `max_characters`.